**Matching analytics records to people**

A data analyst is loading Claude usage data into her company's warehouse and needs to join it to the staff directory, which is keyed by email. She wants to know how a person is identified in the data.

The Claude API's organization Analytics API represents a user in the organization with the `AnalyticsUser` object, which has three fields:

```json
{
  "type": "user",
  "id": "user_...",
  "email_address": "analyst@example.com"
}
```

The `type` field gives the object type and is always `"user"`, which is also its default. The `id` field is a string holding the tagged user identifier, in a form such as `user_...`. The `email_address` field is a string with the user's email address. She can join to the directory on `email_address` and store `id` in its own column. Since `type` never varies, it cannot tell one user from another.